Priya maintains a Python invoicing service that still pins an older 0.x release of the `anthropic` package. She wants to move to the new major version and has been putting off the manual edits.

Claude Code has a command for this move. Version 2.1.239, released August 21, 2026, added `/claude-api upgrade`, which migrates Python projects from `anthropic` 0.x to 1.x. Priya checks her version with `claude --version`, then runs the command in a session:

```
/claude-api upgrade
```

The same release updated the Python reference in the `claude-api` skill bundled with Claude Code so that it describes 1.x. One difference matters for any timeout code she has: in 1.x, timeouts use `anthropic.Timeout`, not `httpx.Timeout`.